**Running an MCP server from a script inside a Claude Code plugin**

A Claude Code plugin may include its own MCP server script, such as `server.js`, and needs a way to tell Claude Code how to launch it and where the file is. The author can write the server definition directly in the manifest, `plugin.json`, and build the script's path from a variable that plugins can reference, `${CLAUDE_PLUGIN_ROOT}`. The definition goes under the `mcpServers` key:

```json
{
  "name": "deploy-tools",
  "mcpServers": {
    "deploy-api": {
      "command": "node",
      "args": ["${CLAUDE_PLUGIN_ROOT}/server.js"]
    }
  }
}
```